**Can a storage choice move inference or data processing?**

No. A team setting up Enterprise Frontier Safeguards (beta) on Claude Platform can't shift the place where model inference runs, or the place where Anthropic processes its data, by putting its customer-owned bucket somewhere else. What the team does control is the location in which its cloud provider stores the bucket's objects, and the setting for that is the bucket's region.